Declaring a JSON Schema for a tool in the Anthropic TypeScript SDK doesn't always mean Claude's arguments are checked against it at runtime. With one of the beta tool runner's two definition helpers, the developer adds any needed checks within `run`, the function executed on a tool call:

```typescript
run: async (input) => {
  if (!Number.isFinite(input.a) || !Number.isFinite(input.b)) {
    return "Invalid input: expected two numbers.";
  }
  return String(input.a + input.b);
}
```

The helper that leaves input unvalidated is the JSON Schema-based `betaTool()`.